The Claude apps gateway performs routing for Claude Code inference. It holds the organization's upstream credential, the one used to reach the model provider, and it can send inference to any of three destinations: the Claude API, Amazon Bedrock, or Google Cloud. Failover between providers is supported and is optional. Anthropic introduced the self-hosted gateway on June 29, 2026.